Hoping for fewer mistakes, a contractor who automates invoice entry with Claude Opus 4.6 is tempted to turn the reasoning setting all the way up. Anthropic advised against that. In its guidance on Claude 4.6 models, the May 13, 2026 article "Best practices for computer and browser use with Claude" did not recommend max effort, the top level of thinking depth, for computer use. In Anthropic's testing, max gave no accuracy benefit over high while further increasing output token cost. The explanation given was that UI tasks are primarily perceptual rather than deeply logical, so the additional reasoning budget goes unused or leads to overthinking. For a hard task that must work the first time, the recommended level on 4.6 models was high. Anthropic cautioned that this advice will change as models evolve.